**Q: What does Omega Point say about training AI on customer data, and does it cite any certification?**

Omega Point makes a statement on each point in its Claude marketplace listing. On training, the wording is "Omega Point never trains models on your data." On certification, the company states that it is SOC 2 Type II certified. Both are Omega Point's own claims about itself, and the training statement concerns what Omega Point does with customers' data. The listing also says that connector users authenticate with their own credentials and see only the data they are entitled to.